A podcast network exports the history of its Claude message batches, the grouped jobs that write show notes, into a database. The Java developer wants one commit per chunk of results, so she needs to see where each chunk ends and decide when the next is fetched.

Manual pagination in the Anthropic Java SDK gives that control. A page object such as `BatchListPage` exposes `items()` for its contents, `hasNextPage()` to tell whether more remain, and `nextPage()` to request the following page:

```java
import com.anthropic.models.messages.batches.BatchListPage;
import com.anthropic.models.messages.batches.MessageBatch;

BatchListPage page = client.messages().batches().list();
while (true) {
    for (MessageBatch batch : page.items()) {
        System.out.println(batch);
    }

    if (!page.hasNextPage()) {
        break;
    }

    page = page.nextPage();
}
```

Her commit belongs right after the inner `for` loop. The loop stops once `hasNextPage()` returns false. The alternative, `autoPager()`, goes item by item and fetches pages automatically.